**Q: Any way to pay extra for quicker output without leaving Claude Mythos 5.2?**

Yes, the feature is called fast mode. It delivers faster output from Claude Mythos 5.2 in Messages API requests, so you keep the same model and gain speed.

The trade-off is cost, since fast mode comes at premium pricing. The $8 per million input tokens and $40 per million output tokens listed for Claude Mythos 5.2 are base prices, so don't use them to budget fast mode traffic. The model's comparative latency is rated moderate within the current Claude lineup. Access to Claude Mythos 5.2 is limited to organizations verified through Anthropic's verification programs.